For three days, a wedding-planning app has retried one planner's connection to a vendor-booking service, and every attempt fails. The agent runs on Claude Managed Agents (beta), with the planner's token saved as an `mcp_oauth` credential in her vault, the set of credentials associated with that user.

Running the `mcp_oauth_validate` operation shows whether more retries make sense. In the Python SDK:

```python
validation = client.beta.vaults.credentials.mcp_oauth_validate(
    credential.id,
    vault_id=vault.id,
)
if validation.status == "invalid":
    print("Ask the planner to authorize the app again")
```

A `status` of `invalid` has two possible causes: the grant is gone, or the OAuth server rejected the refresh with a 4xx response. Either way, the action is to prompt the end user to re-authorize. Waiting and retrying belongs to a different status, `unknown`, which covers transient errors such as a 5xx, a 429 or a network failure.